# Reading an MCP version identifier

A date written as year, month and day (`YYYY-MM-DD`) is how a version of the Model Context Protocol (MCP) specification is identified, and that date is the day the version was released. Implementers who want to know when the next version will arrive can expect two releases a year, spaced six months apart. Under the MCP release cycle, these generally land on the last Tuesday of March and of September.